Two similar-looking numbers show up in the logs of a board-game rules helper, and the developer building its dashboard is unsure which one means "reused." The helper sends a long rulebook to the Claude Messages API with prompt caching, and a cache breakpoint marks the end of the rulebook.

Both numbers describe tokens before that breakpoint. `cache_creation_input_tokens` counts writes: tokens stored in the cache when a new entry is created. `cache_read_input_tokens` counts reads: tokens that were already cached and were retrieved for this request.

The first question about a game therefore shows the rulebook as writes. A second question with the identical rulebook, sent within the entry's lifetime (5 minutes unless the 1-hour duration is set), shows it as reads. If both fields are 0, nothing was cached, likely because the prompt is shorter than the model's minimum cacheable length.